**Q: We call Claude through a few clouds, and our Bedrock service uses Converse. Will tool search work everywhere, and is it still in beta?**

The tool search tool, which lets Claude 4.5 and later models load tools on demand from a large catalog, has stable status. These platforms support it:

- Claude API
- Amazon Bedrock
- Claude Platform on AWS
- Claude Models on Google Cloud, in both the Anthropic managed and Google managed forms
- Microsoft Foundry

Your Converse service is the catch. On Amazon Bedrock's bedrock-runtime, tool search is offered through the InvokeModel API, and the Converse API doesn't have it. To use tool search there, that service would need to send its requests through InvokeModel.